**`stop_sequences` in the Claude API**

`stop_sequences` is a parameter of `client.messages.create` that takes a list of strings. Each string is a stop sequence: as soon as Claude generates it, the response ends. In this Python example, `client`, `model` and `messages` are already defined, and generation halts when Claude writes three backticks:

````python
message = client.messages.create(
    model=model,
    max_tokens=1000,
    messages=messages,
    stop_sequences=["```"]
)
````